**Q: I saw a Coursera listing in the Claude marketplace. What is it actually for?**

The Coursera connector links Claude to an organization's learning content so that its trusted Coursera catalog is available inside Claude conversations. A connector, in this sense, is an integration that gives Claude access to an outside service through a set of tools. The listing in the Claude marketplace on claude.com carries the tagline "Transform your prompts into active skill-building" and has an "Add to Claude" button. It describes the connector as a way to bring the organization's Coursera catalog "into the flow of your Claude conversations," so that learning material can be found and used while chatting with Claude.